**Can I force Claude to pick from a fixed list of labels?**

*I'm classifying support tickets as billing, bug, or other through the Claude API. I want only those values back, with no prefill.*

Put an `enum` in a schema and send it with structured outputs, the Messages API feature (set with `output_config.format`) that makes Claude's response follow your schema. The `enum` limits that value to the options you list.

One exception matters for your matching logic. On Claude 5.5 and earlier models, the limit holds apart from capitalization, so the letter case of a returned label may not match your list exactly. If you run one of those models, compare labels in your code without depending on case. End `messages` with a `user` message, as with any request that replaces a prefill.